**Reaching http://localhost:3000 with the spreadsheet analyst**

To get the Claude Managed Agents spreadsheet analyst running at http://localhost:3000 without Claude's guided walkthrough, a developer needs credentials, a pair of resources and a dev server. Credentials come from a CLI login or from an exported `ANTHROPIC_API_KEY` that is also placed in `.env` for the app. The resources, a single agent and a single environment, are created once. These steps make up the manual route in the assistant-ui quickstart README:

```bash
ant auth login                  # or export ANTHROPIC_API_KEY (and put it in .env for the app)
ant apply agents environments
npm run dev
```